**Briefing: What the VideoDB Plugin Does with Media**

**Subject.** VideoDB, a plugin in the Claude marketplace, handles video search, subtitles, clips, highlights, Shorts and Reels, summaries, transcripts and video editing. This briefing collects what its listing says about models, server actions, live capture and cost.

**Where AI output comes from.** VideoDB's hosted AI models produce the plugin's answers, summaries and translations.

**What the server can do.** According to the marketplace listing, the VideoDB server:

- uploads media;
- creates shareable links for playback and download;
- switches collections between public and private;
- sends webhook alerts and feedback;
- can permanently delete media, collections and analysis data.

The last item is described as permanent, and it extends beyond media files to whole collections and to analysis data.

**Live capture.** One of the plugin's skills, screen-recorder, deals with screen recording and live video. The listing attaches a condition to it, which is prior notice and consent from affected people. The skill connects cameras or live streams that use RTSP, RTMP or HLS. It also monitors events and sends webhook alerts, so webhooks appear both in this skill's description and among the server's actions.

**Cost.** Account credits are consumed by processing and by GPU sandbox compute.